An alarming forecast lands on the desk of a founder whose board-game rules assistant runs on the Claude API: each candidate setup in the migration tests costs more per question than expected for live traffic.

Cost readings taken during a model × effort walk, the search across models and effort levels, are cache-cold. The tested combinations cannot be counted on to share a prompt cache, so production cost comes out lower than walk cost by the cache rate. Multiplying a cold reading by monthly volume overstates the bill.

Two fixes are available. The founder can warm the cache for each combination before measuring it; a nonzero `cache_read_input_tokens` in responses shows that cache reads are happening. Or she can leave the runs as they are and annotate each cost reading as cold, so that nobody takes it for a production figure.